While wiring a game studio's build-status MCP server to Claude, a developer prepares the first-time setup run. She has supplied credentials and an output location, and assumes the tool already knows where to send its requests.

It has to be told. In MCP tunnels on Claude Platform (research preview), the `setup init` command, which registers the tunnel's CA certificate and retrieves its token, needs the Claude API base URL. The `--api-url` flag sets it, and the value is required. She can pass it on the command line:

```bash
docker compose run --rm setup init --api-url "<claude-api-base-url>" --output dir:/path
```

Alternatively, `setup init` reads the same setting from the `API_URL` environment variable. If `API_URL` is set in the setup container's environment, she can leave the flag off the command.